**What can a connector in Claude actually do?**

*Q: I'm new to Claude and keep seeing "connectors" mentioned. Do they only let Claude look things up, or can it change stuff too?*

They can do both. A connector links Claude to one of your apps or services so that it can retrieve your data and also take actions there. With Linear connected, Claude can create issues. With Slack, it can send messages, and with Google Drive, it can search your files.

Keep in mind what you agree to when you connect. You are giving Claude permission to access data in that service, and potentially to modify it, within the permissions of your own account. For that reason, connect only services that you trust and that your work actually needs.